A single response longer than 128K tokens exceeds what Claude Fable 5.2, Opus 5.6, Sonnet 5.6 and Haiku 5.5 return through the synchronous Messages API. The Message Batches API can go up to 300k output tokens on nine models: Claude Haiku 5.5; Claude Sonnet 4.6, 5 and 5.5; and Claude Opus 4.6, 4.7, 4.8, 5 and 5.5. Of the four latest models, Haiku 5.5 is the one in that group. The larger limit requires the beta header `output-300k-2026-03-24`.